# Timeline of one workflow run in Claude Managed Agents

This walkthrough follows a single run in Claude Managed Agents (beta), where a workflow is a program that an agent writes to run other agents, and a workflow run is that program's execution. The imagined task is a summary of several hundred support transcripts.

**1. The agent writes and launches.** The agent that the session runs writes the workflow and starts the run within one turn. No approval step sits between the two. If you had wanted to see the plan beforehand, you would have told the agent to describe the run and wait for your approval. If a run you didn't approve gets going, ask the agent to stop it.

**2. The run announces itself.** As the run starts, a `workflow_run.created` event shows its name, its description and its phases, which are the named stages of the work.

**3. The server takes over execution.** The workflow runs in the background. Meanwhile the session's agent is free to continue working or to end its turn, and it can check on the run. It could also have other runs open, because one session can hold several at once.

**4. The program fans out.** Fanning out means running many agents at the same time, here to read the transcripts. Each agent returns a result, and the program can hand that result to another agent, such as one that merges the summaries. All of the run's agents work with the same files in the session's sandbox.

**5. The run ends.** The session's agent gets a turn to read what the run did. It can reply to you or start a further run. In some cases this turn comes later or doesn't come, so a client shouldn't assume that it follows right away.